Samuel, a database administrator, has one script that rates how risky a command is and another that should react to the rating. He needs the first to pass its answer to the second.

The plugin-dev toolkit's hook-development reference for Claude Code, "Advanced Hook Use Cases", names this hook chaining via state: hooks share data through a temporary file. The first hook saves a risk level:

```bash
risk_level=$(calculate_risk "$command")
echo "$risk_level" > /tmp/hook-state-$$
```

The second reads it back, using "unknown" if the file can't be read:

```bash
risk_level=$(cat /tmp/hook-state-$$ 2>/dev/null || echo "unknown")

if [ "$risk_level" = "high" ]; then
  echo "High risk operation detected" >&2
  exit 2
fi
```

A "high" rating sends "High risk operation detected" to stderr and exits 2. The reference attaches a warning that Samuel has to respect: this works only for sequential hook events, such as PreToolUse then PostToolUse, and not for parallel hooks.